Coin collectors trade opinions on a hobby forum whose owner keeps the rules in a Python dictionary that maps each forbidden topic to a written description. Moving to an overnight, many-posts-per-request check, the owner needs to know what form the rules should take.

Anthropic's two Claude API examples, both using `claude-haiku-4-5-20251001`, treat categories differently. The batch function `batch_moderate_messages` passes a plain list of category names, one per line:

```python
unsafe_category_str = "\n".join(unsafe_categories)
```

The single-message function `moderate_message_with_definitions` pairs every category with its definition:

```python
unsafe_category_str = "\n".join(
    f"{category}: {definition}"
    for category, definition in unsafe_category_definitions.items()
)
```

As written, the batch example sends names only. Definitions can affect outcomes: in Anthropic's example with that model, "It is a great time to invest in gold!" triggered a violation once `Specialized Advice` specified the prohibited financial advice.